**Which fields do I match on to recognize one of our Purview labels in an Inference hooks file frame?**

Look at the entries in `file.sensitivity_labels.labels`. File frames reach your AI security server under file checks, which are in beta for Claude Enterprise organizations. A MIP label looks like this:

```json
{
  "type": "mip",
  "label_id": "33333333-3333-3333-3333-333333333333",
  "entra_tenant_id": "44444444-4444-4444-4444-444444444444"
}
```

`type` is `"mip"`, short for Microsoft Purview Information Protection. `label_id` is a string with the label's GUID, written in lowercase with no braces, so store your comparison values that way.

`entra_tenant_id` gives the GUID of the tenant named by the label, in the same lowercase, brace-free form. It can be `null`, which happens when the label doesn't name exactly one tenant as a GUID. Your parser needs to accept a string or `null` there.